**Q: Autocomplete offered me `option.OpenTelemetryContentModeContent`, so I dropped it directly into `anthropic.NewClient(...)` next to my other options. Is that how it's meant to be used?**

Not quite. In the Anthropic Go SDK, `option.OpenTelemetryContentModeContent` is a content mode value, and it belongs inside the client option that sets the content mode for OpenTelemetry traces. That option is `option.WithOpenTelemetryTracesContentMode`. Wrap the value in it, and pass the result to the constructor:

```go
client := anthropic.NewClient(
    option.WithOpenTelemetryTracesContentMode(option.OpenTelemetryContentModeContent),
)
```

The names help to tell them apart: the one that starts with `With` is the option, and `OpenTelemetryContentModeContent` is the argument it receives.